**Adding and listing a tunnel's certificates from TypeScript**

A tunnel's certificates live at /v1/tunnels/{tunnel_id}/certificates in the beta Tunnels resource. A GET there lists them as a `BetaTunnelCertificatesPageCursor`, and a POST there creates one, returned as a `BetaTunnelCertificate`. For a developer using the Anthropic TypeScript SDK, passing the tunnel's ID to `list` or `create` on `client.beta.tunnels.certificates` makes these requests.

```ts
// GET /v1/tunnels/{tunnel_id}/certificates
client.beta.tunnels.certificates.list(tunnelID, { ...params })
// POST /v1/tunnels/{tunnel_id}/certificates
client.beta.tunnels.certificates.create(tunnelID, { ...params })
```